Priya runs infrastructure for a logistics company. On Monday morning, the process that serves her team's coding sessions has died seconds after launch four times running, and she is about to restart it a fifth time.

That process is a runner in a Claude Code self-hosted environment (public beta on Team and Enterprise plans), which runs cloud sessions on machines inside her network. When a runner has exited right after starting several times in a row, she should stop and diagnose before restarting again. There are four things to check:

1. The last `[runner:fatal]` or `error:` line, which says why the runner stopped.
2. What the service's environment can reach.
3. The environment secret.
4. The environment's **Activity** tab on the **Cloud environments** page.

For guided diagnosis on the runner host itself, she can run the runner's doctor subcommand.